**I'm streaming from the Claude API and got a 200, so I figured the request was safe. Then it died partway and the SDK never retried. Why?**

A 200 at the start of a stream doesn't guarantee a clean finish. With a streaming response delivered over server-sent events (SSE), an error can occur after the Claude API has already returned that 200. Such a failure doesn't follow the standard HTTP error mechanisms. It reaches you as an error event in the middle of the stream.

The missing retry is expected, because the SDK doesn't retry errors that occur within a stream. Your code has to catch the mid-stream error while consuming the events and decide for itself whether to send the request again.